Routines, tangled ideas and big projects are the three kinds of work that Anthropic suggests people bring to Claude when it encourages delegating whole tasks. The instruction Anthropic gives users is "Hand Claude a task, not just a question." That sentence appears under the heading "Give Claude more" on the Claude product overview page, whose address is claude.com/product/overview.